A materials manager opens an export in which a record claims it was last edited next week. In the same dataset, one item is measured two different ways. She wants to know what can be trusted.

Two integrity flags in the data-consolidate skill of Anthropic's Claude for Manufacturing plugin apply to any tab. `future_timestamp` fires on a created, last-modified or transaction date later than the run time. When it fires, the exporting system's `as_of` value is untrusted. Due, promised and delivery dates are excluded from this test, so an order promised for next month doesn't raise it.

`units_conflict` fires when one key carries two units. No total is computed across them and no conversion is made, so her report won't show a combined quantity for that item.